**Q: We're already on one cloud provider. Doesn't that settle where our AI agents have to run? I assumed it was all one choice.**

Not according to Justin Spratt of Quantium, the Australian AI and data analytics company. In a Claude Enterprise customer Q&A with Anthropic, he said: "The thing most enterprises don't realize yet is that the agent layer doesn't technically have to be tethered to the infrastructure layer." Enterprises treat the two as a single decision, he said, and added, "It isn't." Spratt did note that enterprises default to whatever cloud they're already in. That is part of why Quantium builds agents natively on hyperscaler platforms such as Amazon Bedrock and Google Agent Platform and deploys Claude models from there.